**Keeping an audit trail with Anthropic-bound telemetry turned off**

An organization that runs Claude Desktop on third-party (3P) and disables telemetry to Anthropic can still keep an audit trail of session activity. The recommended method is exporting that activity to the organization's own OpenTelemetry collector. This path is separate from what goes to Anthropic, so one doesn't depend on the other. What arrives at the collector should not be treated as a full account of each session, because the export isn't complete.